**Can the alert emails from our self-hosted Claude Managed Agents server show a friendly sender, like "Agent Alerts" in front of the address? It'd look nicer in the inbox.**

The sender setting doesn't allow that. `mail.from` (environment variable `CMA_MAIL__FROM`) is the address that the emails come from, and it can't include a display name, meaning a readable label attached to the address. Give it the bare address:

```yaml
mail:
  host: smtp.example.com
  from: cma-server@example.com
  recipients:
    - alerts@example.com
```

You also can't skip it. `mail.from` is one of three required email settings, along with `mail.host` and `mail.recipients`, and it has no default. Once any `mail` setting besides the password is present, a server without `mail.from` doesn't start.